# Steering an agent through its prompts

Enabling a tool in a Claude Agent SDK agent makes the tool available, but the model still chooses whether to call it. Anthropic's Agent SDK workshop, written in Python, shows how that choice depends on two texts: the user's request and the system prompt, which holds the agent's standing instructions.

A request may simply not need tools. "Say hi" can be answered without looking anything up. The system prompt may also fail to encourage tool use. The workshop's starter prompts nudge the model toward its tools, and a participant who rewrites a prompt may drop the nudge without noticing. An explicit request helps in either case, for example "Use your research tools to find...".

Sub-agents, the helper agents to which work can be handed, add a further condition, because the model has to be told to delegate. The workshop's shared runner handles this by appending a "you can delegate to these sub-agents" suffix automatically. Overriding the system prompt assembly can remove the suffix. A direct instruction such as "Delegate the research to the researcher sub-agent" is worth trying when delegation stops.

The system prompt also governs quality. When everything runs but the results are poor, the remedy is greater specificity. "Be helpful" is too vague to act on. "When given a ticket, first look up the customer, then search the KB, then draft a response" names concrete steps in order.

Experiments that involve `config.py` have one mechanical requirement. The workshop reads that file once at startup and does not hot-reload it, so an edit has no effect on a running agent. Exit with Ctrl-C and start again:

```bash
./workshop demo
```